A freight company books shipments through an old desktop program that has no API. Clerks copy details from a spreadsheet application into it by hand, then check on screen that the confirmation appeared. A developer has been asked to automate the whole routine.

The computer use tool on Claude Platform fits, because it operates a full desktop. Claude receives screenshots and issues mouse and keyboard actions, so it can drive any application a human can, and for that reason the tool subsumes most others. It is meant for arbitrary GUI interaction that more specific tools can't reach: legacy software without an API, visual verification steps, or workflows spanning multiple desktop apps. The freight routine involves all three. The developer enables it by putting `{ "type": "computer_toolset_20260801" }` in the `tools` array of the Claude API request.